An IT consultant, Marcus, looks after three clients' Claude organizations and can't work out why a shareable joining URL appears ready in one, switched off in another, and missing in the third. The feature is the invite link, which lets teammates join an organization without individual email invitations, and its availability depends on the plan and on SSO (single sign-on).

His first client recently created a Team plan organization, where invite links are enabled by default for new organizations. The second is on an Enterprise plan without SSO, where invite links start disabled and have to be turned on, for example by an Admin under Organization settings > Members. The third organization uses SSO, and invite links are not available for SSO organizations, so Marcus has no toggle to find there.